Every claim that code is reachable needs a fixed reference, so Claude is instructed to record the pin from its starting instructions and to treat each reachability claim as relative to it. The code analyzed is only the local checkout those instructions name; nothing is to be fetched. These rules form part of the baseline step in Default Attack Surface Reduction, stage 1 of the Claude Security plugin's attack-surface-analysis pipeline, which begins without any handoff.